On a generic TypeScript Agent SDK hook input, `agent_id` and `agent_type` can be undefined, since `BaseHookInput` marks both optional. After narrowing the `HookInput` union to `hook_event_name: "SubagentStart"`, both are plain strings and need no undefined check. The type giving that guarantee is `SubagentStartHookInput`, which a callback on the `SubagentStart` event receives.

```typescript
function logSubagentStart(input: HookInput) {
  if (input.hook_event_name !== "SubagentStart") return;
  const id: string = input.agent_id;
  const kind: string = input.agent_type;
  console.log(id, kind);
}
```